Code written for a `0.x` release of the Anthropic Python SDK needs review if it calls the legacy Text Completions API, or relies on deprecated request parameters, type aliases, exports or helper arguments, because all of those are gone. It also needs review if it passes `httpx` objects (the SDK now uses `httpx2`), reads `.with_raw_response` results (now the new response classes), sends bytes header values (no longer working) or depends on header name casing (now matched case-insensitively). Bedrock users must supply a region, and unknown Bedrock streaming events are skipped. Together these are breaking changes of the SDK's v1 release.